**I trimmed my `MessageCreateParams` builder chain and now the project won't build. Bug in the SDK?**

If one of the lines you removed set a required parameter, that is the intended behavior. In the Anthropic Rust SDK (beta), `MessageCreateParams::builder()` exposes one method per request parameter of the Claude API call, and code that omits a required parameter is rejected at compile time. You learn about the mistake from the compiler, before any request is sent. Compare your chain with a complete one:

```rust
let params = MessageCreateParams::builder()
    .model(Model::ClaudeOpus5_6)
    .max_tokens(1024)
    .messages([MessageParam::user("Hello, Claude")])
    .build();
```

Restore the missing method call and compile again.